A bare number for a numeric question, a bare ID when an ID is wanted, and the exact requested wording for a name or piece of text: these are the answer formats that the evaluator prompt of the Claude Cookbook tool evaluation notebook (published September 10, 2025, Python, model `claude-sonnet-4-6`) asks the agent to use, keeping the answer concise. For a task the agent cannot solve, the prompt specifies a fixed marker, `<response>NOT_FOUND</response>`. Every final answer, solved or not, goes inside `<response>` tags.